# How to Evaluate Claude on Your Own Data Analysis

An eval, short for evaluation, is a systematic test of how well Claude performs on a type of task you care about. For data work, a lightweight version needs nothing more than an analysis you have already done by hand.

1. **Find a dataset you analyzed manually.** Your earlier results serve as the answer key.
2. **Write prompts that ask Claude to do the same analysis for you.**
3. **Compare Claude's results with your originals.** Do this for every response, measuring it against what you know to be true, and keep a running list of gaps.
4. **Note the patterns and refine your prompt.** One pattern you might find is that Claude gets the numbers right but misses the overall trends in the data.

While comparing, look beyond the final figures and ask three questions drawn from the delegation diligence loop, Claude Academy's method for testing AI on known data:

- What did the AI produce?
- How did it approach the task?
- How did it communicate its findings?

Sort each gap you record into one of two groups. If adding more description to the prompt brings Claude to the correct outcome, write that detail down and include it whenever you request this analysis again. If better description does not help, you may be looking at a legitimate capability gap, which tells you something about what to keep doing yourself.

Running this exercise sharpens your intuition for working with Claude on the tasks that matter to you, and it reveals where your review and refinement effort is best spent.